**Read permissions in a corporate launcher's macOS sandbox**

When an organization's launcher starts Claude Code for Claude Desktop on 3P inside its own sandbox, the read rules must cover at least these items:

- the certificate files
- `/etc/hosts`
- `/Library/Application Support/ClaudeCode/`
- `~/Library/Application Support/Claude-3p/local-agent-mode-sessions/`
- `com.anthropic.claudecode.plist` under `/Library/Managed Preferences/`
- `~/Library/Caches/claude-hostloop-plugins/`
- the owner and permissions of `/`, `/Library`, `/Library/Application Support`, and `/Library/Managed Preferences`

These allowances come on top of Apple's `bsd.sb` profile and `process-fork`, and they are a minimum rather than a complete list.